A quick history of a scheduled agent's firings takes two lines of Python: print each timestamp beside either the session that was created or the type of error that blocked it. In the Claude Managed Agents beta, those records are deployment runs, and the method that yields them is `client.beta.deployment_runs.list`.

```python
for run in client.beta.deployment_runs.list(deployment_id=deployment.id):
    print(run.created_at, run.session_id or run.error.type)
```

Passing `has_error=True` alongside `deployment_id` keeps only the failures, each with a readable `run.error.type` and `run.error.message`.